`/shorten` is a command included in the Linkly plugin for Claude, which the Claude marketplace lists. Running it shortens URLs with Linkly, and it accepts a single URL or several. Naming the resulting link is optional, so a user can supply a name or leave it out. The command sits alongside the plugin's link-hygiene skill.